A user who accepts a Model Context Protocol (MCP) server's request for a GitHub username produces this client reply, an ElicitResult:

```json5
"inputResponses": {
  "github_login": {
    "action": "accept",
    "content": { "name": "octocat" }
  }
}
```

The key matches the server's `"github_login"` entry in `inputRequests`, which used method `elicitation/create` with params `mode` set to `"form"`, `message` and `requestedSchema`. The exchange is an example from SEP-2322, Multi Round-Trip Requests, created 2026-02-03. It is a Final proposal kept as history, and the current specification overrides it where they differ.